**Which name appears in an MCP tool list**

Hana builds a chat interface for a veterinary clinic, and receptionists dislike seeing `fetch_appt_slots` in the tool menu. She started a lookup table of friendly names by hand.

The Model Context Protocol (MCP) specification, version 2026-07-28, already provides readable names. `ToolAnnotations`, the object in a tool's `annotations` field, includes `title`, an optional human-readable title for the tool. The `Tool` itself can also have a `title`. The display name follows a fixed precedence: the tool's `title`, then `annotations.title`, then `name`.

```json
{
  "name": "fetch_appt_slots",
  "inputSchema": { "type": "object", "additionalProperties": false },
  "annotations": { "title": "Open Appointments" }
}
```

This tool has no top-level `title`, so Hana's client displays "Open Appointments". Had both titles been missing, it would fall back to `fetch_appt_slots`. Like every annotation, `annotations.title` is a hint and may not describe the tool faithfully.